**`not_found_error` on a session lookup. Is my request badly formed?** *I've been staring at the JSON for twenty minutes.*

The JSON is the wrong place to look. With Claude Managed Agents (beta), HTTP 404 `not_found_error` says that the resource you requested doesn't exist, so check the session ID you are passing. Problems with the request itself have their own codes:

| Status | `error.type` | Meaning |
|---|---|---|
| 400 | `invalid_request_error` | Malformed request or missing required parameters |
| 404 | `not_found_error` | The requested resource doesn't exist |
| 413 | `request_too_large` | Request body exceeds the maximum allowed size |

The `error.type` value is nested under `error` in the response body. Reviewing your payload's structure fits a 400, and shrinking the payload fits a 413.